**Why enabling HIPAA on Claude Enterprise is only the first step for local products**

Turning on HIPAA for a Claude Enterprise organization and accepting Anthropic's Business Associate Agreement (BAA) does not by itself complete the setup for Cowork (local mode) and Claude Code (local mode). A second, distinct action exists for those two products, and the person who performs it is the organization's Primary Owner. When BAA coverage for Claude Code or Cowork is described as depending on this extra step, the step is called applying "the HIPAA configuration".